**Q: The law on AI and privilege keeps shifting. What has Anthropic said it will do for lawyers who use Claude as things change?**

It has named three ongoing commitments. Anthropic says it will keep publishing how its systems work, keep its commercial terms aligned with what professional responsibility guidance requires, and keep engaging in the public conversation as the law develops. For details on what Anthropic sees of customer data, it points to its Trust Center at https://trust.anthropic.com/ and its article on data retention practices. These commitments don't settle your firm's own position. Anthropic encourages anyone making deployment decisions about Claude to discuss them with their own counsel, since whether a configuration meets confidentiality, privilege or regulatory obligations is a question for that counsel.